A backend developer running the eval behind the latency cookbook sees her agent report a settlement figure and wants to know which rules produced it. The eval is desk_agent, in the anthropics/claude-cookbooks repository. It simulates a desk assistant for auto claims at Acme Insurance, a made-up insurer, and the assistant follows a long policy manual placed in its system prompt.

The rules she wants are in Section 9 of that manual, "Desk Settlement Procedure (Live Calls)". It applies when an adjuster asks for a settlement figure on a first-party physical damage claim while the customer is on the line, and its steps are worked in order. The last five steps finish the job: 9.6 handles the deductible, 9.7 towing and rental, 9.8 the amounts, 9.9 the fraud score, and 9.10 the verdict.